Real estate agents will soon forward one-page digests of purchase agreements to their buyers straight from a brokerage app. The digests come from Claude Opus 5.6 through the Claude API, and the current template shows only the brokerage logo and the bullet points. A buyer would have no way of knowing that a lawyer did not write them.

Liability is a deployment consideration for any legal summarization product built on Claude. Errors in the summaries could lead to legal liability for the organization or for its clients, so the team needs to understand the legal implications of such errors before going to production.

The concrete step is to provide disclaimers or legal notices that clarify two points: the summaries are generated by AI, and they should be reviewed by legal professionals. The developer adds that notice to the digest template.